A platform operations engineer notices that some new servers are missing from the company's asset inventory. She suspects that data has stopped flowing in, and she wants to check the state of the feeds by asking in plain words.

The inventory is in JupiterOne, a platform that maps cloud resources, identities, devices and vulnerabilities into a queryable graph. Among the abilities of the JupiterOne connector for Claude is reviewing integration ingestion status, meaning the state of data being brought in through integrations. The connector provides five integration tools: `get-integration-definitions`, `get-integration-instances`, `get-integration-events`, `get-integration-job` and `get-integration-jobs`.

All five names begin with `get`. They cover definitions, instances, events and jobs, and the job tool appears in both a singular and a plural form. She asks about ingestion status in natural language, and each action runs with her existing JupiterOne user permissions.